**Saved Fable 5.1 picks in Claude Code 2.1.321**

Saved Fable 5.1 model picks were changed in Claude Code 2.1.321 to move to `fable`. The timing depends on the plan. On Pro and Max plans the move happens at once, while on Team and Enterprise plans it happens once the organization allows it. The same release made Claude Fable 5.2 the default Fable model. A user who wants the earlier model can switch back:

```
/model claude-fable-5-1
```